The Claude Managed Agents harness, the pre-built layer that runs Claude as an autonomous agent on managed infrastructure, comes with performance optimizations. It supports built-in prompt caching and compaction, along with other optimizations of the same kind. Their purpose is to produce agent outputs that are both high in quality and efficient. Claude Managed Agents is a beta product from Anthropic, and these optimizations are part of its harness.